Auto Drafts is the Superhuman Mail feature that prepares replies to email. The plugin's Claude marketplace listing describes it this way: "Drafts replies in your own voice, so you can respond faster." Superhuman Mail is an email and calendar assistant for Gmail and Outlook, and Auto Drafts appears in its listing next to Auto Labels and Auto Archive.